Anthropic's commerce agents guide of September 2, 2026 recommends starting points for a model sweep, the run of an entire eval suite across candidate models and effort levels. Merchant agents, whose tasks are analysis-heavy, should start at Opus. Consumer agents, where latency weighs more, should start at Sonnet. The guide leaves the final decision to the numbers, noting that Opus 5's lift on cart-driving tasks sometimes justifies the cost difference over Sonnet and sometimes doesn't.